**Resumable Messages: closing out a finished turn**

Resumable Messages (Claude API beta, header `resumption-2026-10-08`) spread one assistant turn over several requests, and the turn is over when a response stops with a value such as `end_turn`. Two steps follow. First, that response's `content` goes into the one `assistant` message that already collects the turn's complete blocks. Second, the next `user` message is sent without a resumption token:

```json
"resumption": {"type": "enabled"}
```

There is one rare exception. If the response shows `schema_enforcement_failed`, the client discards it and does not run the tool calls that it contains.